Review instructions that exceed a size limit may be cut or left out of a review. Since Claude Code 2.1.280, a team can learn when this happened to its REVIEW.md instructions, along with which file was affected and which limit applied. That information appears in the Code Review check run.